Kenji wants Claude to clear old exports out of one Cloud Storage bucket, `example-reports`, from his team's Slack channel. The all-at-once delete doesn't go through, and he is tempted to drop the final slash from the permitted path to make it work.

He should leave the slash in place. The setting is **Path prefixes** on a Google Cloud connection in Claude Tag's federated agent access, where a bucket's XML API path is listed as `/example-reports/`. Without the slash, `/example-reports` also matches other buckets whose names start the same way, such as `example-reports-private`.

The slash has a cost: `/example-reports/` doesn't cover a bulk delete, which is sent to `/example-reports?delete`. Kenji keeps the prefix as it is and has Claude delete the objects one at a time.